Threads in a redesigned Claude project are the Claude Code cloud sessions that receive delegated work from the project's coordinator. A thread does not have to handle its assignment as a single piece. When needed, it can further split the delegated work into pieces using subagents, loops and workflows. Anthropic gives the purpose of this further division as letting large assignments finish faster.